The `end_turn` stop reason is not a safe exit signal for a tool loop that uses async tools on the Claude Messages API. An async call is one first answered with `status: "running"`, and it stays running until its final result is in `messages`. Claude can end its turn during that time. A loop that exits on `end_turn` quits too early, and so does one written as `while stop_reason == "tool_use"`. While a call is running, the loop should wait for its result and send it in a new `user` message.